**Q: What's idle compaction in Claude Code?**

Idle compaction is a terminal feature added in Claude Code 2.1.299. When a conversation has reached 200K tokens or more and then sits idle for about 54 minutes, Claude Code compacts it. The timing is tied to the prompt cache, which lasts one hour: compacting at roughly 54 minutes gets the job done before that cache expires. As a result, the next message you send doesn't have to reprocess the entire conversation. The 200K-token minimum is the default and can be changed with `CLAUDE_CODE_IDLE_COMPACT_MIN_TOKENS`.